Claude for Manufacturing, a plugin from Anthropic's claude-plugins-official repository, divides responsibility for scheduling into two halves, and both have to hold. The plugin's half is a run that is safe to execute unattended: it asks nobody anything, it is idempotent (a repeat run rewrites the result instead of adding another), and it reports its own gaps rather than stalling on them. The host's half is the trigger, meaning whatever wakes a Claude session on a cadence.